**Worked example: a bounded continuation loop for Claude web search in Python**

Suppose a research script asks `claude-opus-5-6` for a broad survey using the web search tool. Web search is a server tool, so the Claude API executes the searches itself in a server-side agentic loop. When a turn runs long, the API might pause that loop and return `pause_turn` as the stop reason. Claude picks the turn up again when the paused response is passed back unchanged.

This version uses the Python SDK:

```python
import anthropic

client = anthropic.Anthropic()
tools = [{"type": "web_search_20250305", "name": "web_search", "max_uses": 10}]
messages = [{"role": "user", "content": "Survey recent work on solid-state batteries"}]

response = client.messages.create(
    model="claude-opus-5-6", max_tokens=4096, messages=messages, tools=tools
)

for _ in range(5):  # this script's own limit on continuations
    if response.stop_reason != "pause_turn":
        break
    messages.append({"role": "assistant", "content": response.content})
    response = client.messages.create(
        model="claude-opus-5-6", max_tokens=4096, messages=messages, tools=tools
    )

print(response)
```

Follow one possible run. The first call pauses, so its `response.content` becomes an `assistant` message after the user message, and the second call goes out with identical `tools`. That second call pauses too, which is allowed: a continued turn can pause again. The loop therefore tests `stop_reason` after every response and exits when a different value arrives. The limit of five is the script's choice, the same kind of cap any retry loop has.

Notice that the code appends and never overwrites. Each continuation carries only new content, so the third request needs both paused responses, in order. Omitting the earlier one discards its work and can produce a 400 error.